Someone who wants a Model Context Protocol (MCP) specification feature deprecated, wants its deprecation timeline extended, or wants a Deprecated feature brought back to Active does not need to be a maintainer to raise it. The Feature Lifecycle and Deprecation policy opens all three proposals to any contributor. The requirement is that the proposal be submitted as a SEP (Specification Enhancement Proposal) with a sponsor, after which Core Maintainers decide on approval.